The parent organization admin role covers two tasks for admin keys under Centralized Management on admin.claude.com. An admin can create and delete a cross-organization key (one that works in all organizations under the parent) when it has group scopes only, and can create a parent-level key with `read:analytics`. A parent organization owner can do both as well. Cross-organization keys with Compliance API scopes are reserved for the parent organization owner.